Getting good results from work delegated in a Claude Code conversation depends on being explicit. The request should have a clear scope, should ask for parallel execution if the tasks are independent ("work on all three simultaneously"), and should name the output wanted, such as summaries, specific findings or recommendations. Where unbiased analysis matters, "Use a subagent that does not see our previous discussion" secures fresh context. These four practices are Anthropic's advice for conversational invocation of subagents.